A token from `claude setup-token` can affect which model Claude Code uses by default. When the token is used on a machine that has no saved login, the default model is Sonnet 5.6. A CI runner is a typical example of such a machine. This differs from the Opus 5.6 default listed for Pro, Max, Ultra, Team, and Anthropic API accounts.